Claude 3.5 Sonnet achieved top performance in the internal benchmarks of Nomura Research Institute (NRI), according to Anthropic's case study on the Japanese consulting and IT solutions firm. The result comes from NRI's own internal evaluation and is listed as one of the case study's key results, next to a 50% reduction in review times for complex Japanese business documents containing specialized terminology.